**Create channel group on a Claude Tag bundle's page**

**Create channel group** is the option that turns a typed pattern into a Claude Tag channel rule, which attaches a bundle to Slack channels by name. On the bundle's page, an Owner selects **Add place** under **Where it applies** and types a pattern such as `inc-*` under **Where**. Next comes the **Create channel group** option for that pattern, then a workspace under **Applies to** if the organization has more than one, and finally **Add**. The rule saves immediately and covers that one workspace only.